# How to Look Up and Remove a Service Account Workspace Member

These steps use the Service Accounts endpoints of the Claude API's beta organization API to check one service account's membership of a workspace and then delete it.

**1. Set aside the Admin API key.** An Admin API key will not work here. All five Service Account Workspace Member endpoints (List, Create, Get, Update and Delete) accept only an OAuth access token that carries the `org:admin` scope.

**2. Obtain the token.** Either rely on a workload identity federation (WIF) rule, or log in with the scope named on the command line:

```
ant auth login --scope org:admin
```

**3. Collect two identifiers.** Both calls below address a single member, so the path needs `{workspace_id}` for the workspace and `{service_account_id}` for the service account.

**4. Look up the member.** Call Get Service Account Workspace Member with the `org:admin` token:

```
GET /v1/organizations/workspaces/{workspace_id}/service_accounts/{service_account_id}
```

**5. Remove the member.** Delete Service Account Workspace Member keeps that path and switches the HTTP method:

```
DELETE /v1/organizations/workspaces/{workspace_id}/service_accounts/{service_account_id}
```

The lookup in step 4 only reads, yet it has the same credential requirement as the deletion in step 5: an OAuth access token scoped to `org:admin`, with Admin API keys refused in both cases. For the federation route in step 2, Anthropic's reference directs readers to the guide titled "Manage WIF with the Admin API."